**Decision guide: Claude or traditional ML for classifying support tickets**

A team that wants to classify customer support tickets can train a traditional machine learning (ML) model or use a large language model such as Claude. The four questions below concern the data and the categories. A yes to any of them is an indicator in favor of Claude.

*Is labeled training data scarce?* Labeled data means tickets already tagged with the correct category. Traditional ML processes need it in massive amounts. Claude is pre-trained and can classify tickets effectively from just a few dozen labeled examples, which significantly reduces the time and money spent preparing data.

*Will the categories change?* Products and customer needs evolve. Reworking an established traditional ML approach is laborious and data-intensive. Claude adapts to new classes or revised class definitions without extensive relabeling of training data.

*Is the ticket text complex and unstructured?* Traditional models often struggle with such input and call for extensive feature engineering. Claude classifies from content and context instead of depending on strict ontological structures.

*Do the rules depend on meaning?* Some classes are defined by conditions rather than by examples. Claude excels at applying the underlying rule in those cases, while traditional approaches often lean on bag-of-words models or simple pattern matching.

| Situation | Traditional ML | Claude |
|---|---|---|
| Little labeled data | Needs massive datasets | A few dozen examples |
| Shifting categories | Laborious to change | No extensive relabeling |
| Unstructured text | Extensive feature engineering | Uses content and context |
| Condition-based classes | Often pattern matching | Applies the rule |